**Turns out the reference answers in our Claude eval were model-generated. How should we score now?**

You have two options. One is to change the scoring: prefer a rubric, which grades an output against stated criteria, or a pairwise judge, which compares two outputs, over reference similarity. The other is to have a human verify a sample of the references before you rely on them. The reason to act is that similarity to model-written references rewards imitating the model that wrote them, which is different from being correct. One limit stays in place: if you are comparing model A with model B, never use A's outputs as the gold answers.